**Q: I assumed Claude could only read interview feedback in Greenhouse and couldn't write any. Is that correct?**

That assumption is mistaken. The Claude marketplace listing for the official Greenhouse MCP server says Claude can read or create scorecards and their answers, so writing is covered along with reading. The server is the connector that gives Claude tools for a Greenhouse recruiting workspace.

Scorecards share a group with interview functions. Through the same server, Claude can schedule interviews, update them, and see interviewers and interview kits. A reading request from the listing's own examples is "Summarize the scorecards for Priya's final round".